"Working with the API" is the part of the Claude Academy course "Claude with Amazon Bedrock" that follows the course introduction and the overview of Claude models. Its eight lessons are Accessing the API, Making a request, Multi-Turn conversations, System prompts, Temperature, Streaming, Controlling model output and Structured data. The part ends with a 3-minute quiz, which is quiz 1 of the course's 8.